Late and skipped runs on a self-hosted Claude Managed Agents server result from periods when the servers were busy or down. Schedules also don't run at all when the server relies on an authorization service of your own. These are the two explanations to investigate when you have inspected the runs, found no error, and still see no new sessions from a scheduled deployment.